**A strict script that dies on some sessions only**

Oskar likes strict shell scripts and begins each one with `set -u`. His launch script for Claude Code sessions works when a colleague starts a session, but it stops with `unbound variable` when the organization's service identity creates one.

He runs a Claude Code self-hosted environment (public beta, Team and Enterprise plans), and the script is the wrapper that the runner starts in place of Claude Code. Six of the runner's variables can be unset, and under `set -u` Bash halts on expanding an unset one:

- `CCR_SESSION_ACCOUNT_EMAIL`
- `CLAUDE_RUNNER_CLIENT_PLATFORM`
- `CLAUDE_CODE_RUNNER_FORWARDER_ORIGIN`
- `CLAUDE_CODE_REMOTE_SLACK_THREAD_URL`
- `CLAUDE_CODE_REMOTE_SLACK_THREAD_TS`
- `CLAUDE_CODE_REMOTE_SLACK_CHANNEL_ID`

The first is unset when the session token carries no creator email, as in Oskar's failing case. He can keep `set -u` and give each of the six a default:

```bash
CREATOR="${CCR_SESSION_ACCOUNT_EMAIL:-}"
```